**Output schemas are optional on MCP tools, so why would I bother writing one? My JSON already works.**

Declaring an `outputSchema` helps clients and LLMs understand and properly handle your tool's structured output. The Model Context Protocol (MCP) specification version 2026-07-28 lists four benefits. It enables strict schema validation of responses. It provides type information for better integration with programming languages. It guides clients and LLMs to parse and use the returned data properly. It also supports better documentation and developer experience. Declaring one creates an obligation as well: your server MUST then return `structuredContent` that conforms to the schema, and clients SHOULD validate results against it.